The data-explorer template of Claude Code's Playground plugin tells Claude how to word the prompt that a user copies out of a data playground: as a specification of what to build, not the raw query itself. Its sample prompt describes a join, filters, grouping and a top-10 ordering in plain language:

> "Write a SQL query that joins orders to users on user_id, filters for orders after 2024-01-01 with total > $50, groups by user, and returns the top 10 users by order count."